**Q: Help me untangle this. Our staff use claude.ai on the Team plan, the company also has a Claude Console organization, and a contractor has his own individual Console account. Which of these can use the Admin API for usage reports?**

Take them one at a time. The claude.ai Team plan organization can't, because the Admin API isn't available to organizations on that plan. Your company's Claude Console organization can, so use the Admin API with that organization. Its Admin API credentials are what a Console organization sends to the beta Usage and Cost Analytics API.

The contractor's individual account can't create an Admin API key as it stands. He must first set up an organization on the Organization settings page in the Claude Console, at `platform.claude.com/settings/organization`.